Deleting a single credential from a vault on Claude Models on Google Cloud (Anthropic managed), with `DELETE /v1/vaults/{vault_id}/credentials/{credential_id}`, requires the IAM permission `vaults.update` rather than `vaults.delete`. Creating a credential (`POST /v1/vaults/{vault_id}/credentials`), changing one (`POST /v1/vaults/{vault_id}/credentials/{credential_id}`) and updating the vault itself (`POST /v1/vaults/{vault_id}`) need that same permission. Archiving a credential is governed by `vaults.archive`, which also authorizes archiving the whole vault, and reading a credential is governed by `vaults.get`.